A test prompt that requests precisely what an Agent Skill offers says little about the quality of its `description`, since any sensible wording would cause the agent to load the skill. More is learned from a prompt where the skill would be helpful yet the link is not apparent from the text itself, because there the outcome depends on how the description is worded. Prompts of that kind make the most useful should-trigger eval queries, the test cases labeled as ones that ought to activate the skill.